**`results/<timestamp>/`**

`results/<timestamp>/` is the directory that `claude plugin eval` (Claude Code v2.1.269 or later) writes inside the eval directory for every run with at least one case. It contains `aggregate-result.json` and `report.html`, which render the same result data. Add `results/` to `.gitignore`.

```text
evals/
└── results/<timestamp>/
    ├── aggregate-result.json
    └── report.html
```